Code with Claude, Anthropic's series of developer events, is designed for software developers, engineers, and technical leaders who are building with AI. It does not assume one level of experience. Anthropic says that attendees will find sessions tailored to their level, whether they are just getting started with Claude or are experienced builders.